**Q: Setting model traffic and token endpoints aside, what else might a self-hosted Claude Managed Agents server dial out to? I don't want surprise telemetry connections.**

One group follows from your database and your allow lists: the server's database, the MCP servers that you allow, the Git hosts that you allow for repositories that sessions use, and the OAuth authorization servers that you list for workload authorization grants.

A second group exists only when you configure it:

- an OpenTelemetry collector
- identity providers for single sign-on
- a secret manager or key management service, plus the services that issue the server's credential for it
- any other service that you configure the server to call

With no collector configured, the server doesn't connect to one.